**Q: I'm a paralegal setting up ip-legal for our team. Which sign-offs do I need to know before I start?**

Have approvers ready for four actions, which the cold-start interview in the claude-for-legal ip-legal plugin asks about in one batch. They are an ordinary DMCA takedown (the interview notes this is often delegated to counsel or brand protection), a soft letter, a cease-and-desist, and filing suit (its examples are the GC, the CEO or a business sponsor). Your answers feed the /cd and /takedown skills. They are recorded in `## Enforcement posture` in the practice profile, using the approval table in the plugin's template.